A birdwatching app's agent reads sighting reports from one regional ornithology site. Its developer chose `limited` networking for the Claude Managed Agents environment, enabled `web_fetch`, and added the site to the tool's `allowed_domains`. One step is still missing from that setup.

Under `limited` networking, a site that an enabled web tool needs has to be listed in two places: the tool's `allowed_domains` and the environment's `allowed_hosts`. The ornithology site therefore goes into `allowed_hosts` too.

The rule comes from how the environment's `networking` setting relates to the web tools. Of the available choices, `limited` alone restricts `web_fetch` and `web_search`. With any other choice, the networking setting does not hold those tools back, so they should be controlled in the `configs` of `agent_toolset_20260401`: list both, and leave `enabled: false` on whichever one the job doesn't need.